Every failure in a translation agency's setup script prints the same line, "could not register bucket", so the on-call developer keeps rechecking spelling in a request that is already correct. The script needs to say when the obstacle is the organization's standing with Anthropic.

When the Admin API refuses to register a Google Cloud External Storage (Anthropic's record of a bucket for customer-owned storage in Enterprise Frontier Safeguards, which is in beta), `error.details.error_code` gives the reason. Three codes concern the organization:

- `grant_required`: Anthropic hasn't approved the organization to use customer-owned storage.
- `organization_not_eligible`: Anthropic doesn't offer customer-owned storage to the organization. The `message` explains why or asks you to contact your Anthropic account team.
- `provider_not_allowed`: customer-owned storage on Google Cloud Storage isn't available for the organization. Contact your Anthropic account team.

Logging the code together with the `message` tells the developer which case applies.